**Tab, comment and file tools in the Fibery plugin**

The Fibery plugin for Claude, which links Claude to a Fibery workspace, includes tools for tabs, comments and files. Its Claude marketplace listing shows three tab tools: `add_chart_tab`, `add_metric_tab` and `add_table_tab`. It shows three comment tools: `add_comment`, `add_inline_comments` and `add_suggestion_comments`. Two file tools complete this group, `add_file_from_url` and `attach_files`.